**Sorting failures by matching sentences**

A theater box office's seat-exchange bot groups API failures with regular expressions over the error text, and the patterns keep multiplying.

For message threads on the Claude API (beta, header `message-threads-2026-08-12`), where the server holds the conversation between turns, a machine-readable code sits at `error.details.error_code`:

```json
{
  "type": "error",
  "error": {
    "type": "invalid_request_error",
    "message": "thread: a maximum of 4 blocks with cache_control may be provided when `thread` is set. Found 5.",
    "details": {
      "error_code": "thread_unsupported_request",
      "unsupported": ["cache_control"]
    }
  },
  "request_id": "req_011CSHoEeqs5C35K2UUqR7Fy"
}
```

Group by that field, and add a bucket for errors that lack it. Some 400 errors on requests with `thread` carry no `error_code`. A continue request gets one of these when it omits `previous_message_id` or includes `system` or `tools`. In Python, read the parsed body defensively:

```python
code = (body["error"].get("details") or {}).get("error_code")
```